**Our private Claude Code plugin marketplace is cloned over SSH. With auto-update on, will I get a passphrase prompt every time I start a session?**

You won't. When background auto-update (Claude Code's unattended refresh of marketplaces and plugins after a session starts) is on for a private marketplace, its check for new commits uses the git credential helpers you've configured and never prompts. For an SSH remote, a key loaded in `ssh-agent` is what authenticates that check. So the key has to work without a passphrase prompt, and loading it into `ssh-agent` achieves that. The host must also already be in `known_hosts`. Claude Code has no git token of its own, so it depends on the credentials your machine already holds.